**How much to check after a hands-off run**

The less a developer watched a Claude Code run, the more verification its output should get. The amount of checking scales with the lack of supervision, so a run that nobody observed needs the most. This principle of proportional verification comes from the verify-and-share portion of Claude Code in Action, a course on Claude Academy.